After you answer the final call that waits on you, or after the server picks up its work on a `running` thread, the restart can fail in Claude Managed Agents (beta) sessions with async tools. If the failure comes from outside a model request and arrives as a `session.error` event with `retry_status` of type `exhausted`, the thread goes idle although its scripts are still open. The idle event in both of these cases carries the reason `retries_exhausted`.